# Worked example: reviewing a jump from Claude Code 2.1.50 to 2.1.63

Suppose that a developer moves Anthropic's Claude Code from version 2.1.50 to 2.1.63 and reviews which habits and settings the upgrade affects.

First comes a tool result of 70K characters. Under the earlier threshold of 100K characters, it would not have been persisted to disk. Version 2.1.51 lowered the threshold to 50K characters, so the result now goes to disk, which reduces context window usage.

Next, the developer looks at a plugin marketplace whose git operation takes 60s. That exceeded the old default timeout of 30s but fits within the 120s default set in 2.1.51. For a different limit, `CLAUDE_CODE_PLUGIN_GIT_TIMEOUT_MS` configures the value. A second plugin comes from an npm source, and the same release lets the developer install it from a custom npm registry and pin a specific version.

The developer then checks where managed settings can come from. Version 2.1.51 added two routes, a plist on macOS and the Registry on Windows.

Finally, there is a response with three code blocks. Running `/copy`, new in 2.1.59, opens an interactive picker that offers each block or the full response. The developer prefers whole answers and selects "Always copy full response", added in 2.1.63, after which `/copy` skips the picker. Version 2.1.59 also brought auto-memory, so Claude automatically saves useful context, and the developer manages it with `/memory`.